**Q: My colleague says sponsor staff can never be authors on the trial paper under the policy Anthropic's clinical trial protocol skill writes. True?**

That is mistaken. Under the clinical-trial-protocol skill in Anthropic's life-sciences repository, sponsor representatives may be co-authors if they meet the International Committee of Medical Journal Editors (ICMJE) criteria. The skill lists four:

1. Substantial contributions to conception/design or to data acquisition/analysis/interpretation
2. Drafting the manuscript or revising it critically for intellectual content
3. Final approval of the version to be published
4. Agreement to be accountable for all aspects

Investigators and key contributors are eligible for authorship too. When people disagree about authorship, the skill has the dispute resolved by the steering committee or the principal investigator (PI).